Claude API spans join your own OpenTelemetry traces through span nesting. With the Anthropic Python SDK, make the SDK call from inside a span that your application started. Three levels result: your span is outermost, it contains the SDK span, and the SDK span contains the API span.

```python
from opentelemetry import trace

tracer = trace.get_tracer("my-service")

with tracer.start_as_current_span("summarize_issues"):
    client.messages.create(  # client: an Anthropic client
        model="claude-opus-5-6",
        max_tokens=1024,
        messages=[{"role": "user", "content": "Hello, Claude"}],
    )
```